Tomás is partway through setting up his study profile when his child wakes up and he has to leave the laptop. The law-student plugin in Anthropic's claude-for-legal repository lets him stop without losing work. Its cold-start-interview skill accepts "pause", "stop" or "let me come back to this". Claude is then told to write a partial configuration to `~/.claude/plugins/config/claude-for-legal/law-student/CLAUDE.md` with this comment at the top:

```
<!-- SETUP PAUSED AT: [section name] — run /law-student:cold-start-interview to resume -->
```

Unanswered fields get `[PENDING]` markers, which are distinct from `[PLACEHOLDER]`. When Tomás runs `/law-student:cold-start-interview` again and setup finds the paused config, the greeting is: "Welcome back. You paused at [section]. Your earlier answers are saved. Pick up where we left off, or start over?" The skill tells Claude not to re-ask questions he already answered.